Some inputs give the model nothing to work with, such as an empty diff sent to a code-review job on the Claude API. A paragraph about why no review is possible costs output tokens that the job has no use for. The cheaper design lets the model emit a short marker like `<CANNOT_REVIEW>` and halts generation at that point. Unlike `max_tokens`, which cuts by length alone, this exit responds to what the model writes. The mechanism is a stop sequence registered with the sentinel string.